**Q: I turned on "Assignment required?" for Anthropic's Entra app to lock down our Bedrock role, and now people in Outlook see "Your admin needs to grant you access". I thought that setting only touched Bedrock?**

A: It reaches further than Amazon Bedrock. Requiring assignment on Anthropic's Microsoft Entra application covers every Claude for M365 sign-in through that application. That includes per-user configuration, a bootstrap endpoint and Claude for Outlook's mailbox features. The message your users see is what Outlook shows to someone who is not assigned.

Open the application under Enterprise applications in the Microsoft Entra admin center and add the affected people under Users and groups. The intended order is to assign everyone who depends on any of those sign-ins before turning the setting on.